**Got an .h5ad file. How do I see which kinds of cells are in it with Claude?**

With Claude Science added to Claude, attach the `.h5ad` file (or other single-cell data) to a chat and ask Claude which cell types it holds. Claude sends a map of your cells along with its answer. Select that result on a computer to open it in an interactive viewer beside the chat.

Each dot on the map is one cell, colored and labeled by cell type. Tabs above the map change what the coloring represents, so you can switch from cell type to, for example, gene or sample. On a phone or tablet you get only a picture of the result or its text.